`NobodyHardDeletesSlabVersions` is a statement in the bucket policy that the Enterprise Frontier Safeguards (EFS) Terraform setup file attaches to a customer-held Amazon S3 bucket:

```hcl
{
  Sid       = "NobodyHardDeletesSlabVersions"
  Effect    = "Deny"
  Principal = "*"
  Action    = "s3:DeleteObjectVersion"
  Resource  = ["${local.bucket_arn}/slab/*", "${local.bucket_arn}/safeguards-data/slab/*"]
}
```

While it stands, no principal can permanently delete an object version in those two folders. The bucket's lifecycle rules are unaffected and still remove versions. Emptying the bucket requires taking this statement out first.